**Far more token requests than expected**

The identity team at a game studio notices heavy traffic on its token endpoint. It comes from a self-hosted Claude Managed Agents server that runs a playtest analysis agent, and the request count matches the number of model calls one for one.

The server uses the `oauth_exchange` credential supplier, which exchanges a signed assertion at an OAuth token endpoint for the access token it sends to a model gateway. One condition produces exactly this pattern: the token endpoint's reply has no `expires_in`, and the token has no `exp` claim. When both are missing, the server still sends the token to the gateway but doesn't store it. It therefore requests another token on every model call.

The studio should inspect the endpoint's reply and the token it contains. If neither carries an expiry, configure the endpoint to include `expires_in` in its reply or an `exp` claim in the token.